Self-hosted sandboxes in Claude Managed Agents (beta) are environments where your own worker supplies and runs the file and bash tools. They do not support the `github_repository` resource, which mounts a GitHub repository on a session. Loading skills from a repository's root `.claude/skills` directory depends on that mount, so an agent on a self-hosted sandbox cannot load repository skills. The feature works in cloud sandboxes only.